**Which credential should a bot use to deny connector requests and block certain connectors from being requested again?**

Give it an Enterprise Admin API key with the write scope for connector requests. Approving a request, denying one, setting a block and removing a block are all writes in the Admin API's Connectors API, and a Compliance Access Key can perform none of them. The `read:compliance_org_data` scope on such a key opens the read endpoints, including the lists of requests, requesters and blocks, while the Compliance API is on. Before you build the bot, note that the Connectors API is in beta for Claude Enterprise organizations and isn't available to organizations with HIPAA readiness enabled.